About one day a week was all that engineers could give to product development, because 70% of their time went to audits, support and uptime. That account comes from Andrew Baker, Group CIO of the South African bank Capitec, and describes the period after a rebuild on Amazon Web Services had already stopped the month-end outages. The strain traced back to scale: Capitec's systems, designed for perhaps five or ten million clients, were serving 26 million.